Published artifacts fall outside the reach of Delete project. When a Claude Enterprise organization calls this Compliance API endpoint on a project in claude.ai's new projects experience, it deletes the project with its remote sessions, its attachments and the memory Claude keeps for it, subject to some exceptions. One exception is firm: artifacts that the project's sessions published remain afterward.